Freelance developer Mateo has a public HTTPS tunnel running to the MCP server on his laptop, built for a wine merchant. He now needs to get it into Claude, and he has noticed that requests succeed locally but fail through the tunnel's address.

The server goes in as a custom connector. In Claude, Mateo opens the Connectors directory at https://claude.ai/customize/connectors, selects **Add**, then **Add custom connector**, and enters the tunnel's `/mcp` URL. The `localhost` address won't do, because Claude reaches custom connectors from Anthropic's infrastructure.

For the failing requests, he should check how his Express app is created. An app that comes from the MCP SDK's `createMcpExpressApp()` needs the `allowedHosts` option before requests through the tunnel succeed. He should also keep the tunnel up only while testing, since it exposes his local server publicly.